**Automation Mode (agent mode) activation in Claude Code Action**

Automation Mode, also called agent mode, is the Claude Code Action mode that turns on automatically when the workflow provides a `prompt` input. Its trigger is any GitHub event, as long as that input is present. Once active, it executes directly and does not wait for an @claude mention. The behavior is set out in `docs/experimental.md` in the anthropics/claude-code-action repository, which describes experimental features as unstable, unsupported in production, and open to change or removal.